The `onboarding` skill of the Claude for Manufacturing plugin has no required connector; its compatibility note begins "Requires none." Its run produces two outputs. One is a Plant context memory block that records the plant's setup, including commercial rates once the plant has confirmed them. The other is a rendered config profile page that displays the configuration.